Three separate decisions go into the text that a successful Claude API call leaves in your shell: how it is laid out, which fields are kept, and whether a string keeps its quotation marks. The Anthropic CLI (`ant`) gives each decision its own global flag. Layout belongs to `--format`, field selection by GJSON path belongs to `--transform`, and jq-style unquoted strings come from `-r` (`--raw-output`). When you need one bare value, use `--transform` with `-r`. For several fields per item, pair `--transform` with `--format`:

```sh
ant beta:agents list --transform '{id,name,model}' --format jsonl
```